`Setup` is a Claude Code hook event, meaning a lifecycle point at which Claude Code automatically runs handlers you define. It fires only for certain launch commands: when Claude Code starts with `--init-only`, or when `--init` or `--maintenance` is combined with the `-p` flag for non-interactive mode. A launch without one of these flags doesn't trigger it, so `Setup` does not run every time Claude Code starts.

```bash
claude --init-only
claude -p --init "your prompt"
claude -p --maintenance "your prompt"
```